Ten cents saved when nothing pauses, or 28 cents lost when one turn in ten does: that was the trade per session in Anthropic's August 23, 2026 triage runs on Claude Sonnet 5, whose cache reads cost $0.20 USD per million tokens. The 1-hour prompt cache came to $0.70, $0.70, and $0.71 USD with 0%, 5%, and 10% of turns paused. The other option came to $0.60, $0.69, and $0.99 USD on those schedules. The option with that wider swing is the 5-minute prompt cache.